In her first hour on a tide-table app for sailors, a C# developer tries to start an agent run right away and finds that the call asks for two IDs she doesn't have yet.

Managed Agents, a beta feature under `client.Beta`, is set up in order. The environment and the agent come first, and each create call returns an object with an `ID`. The session comes last and points at both.

```csharp
var environment = await client.Beta.Environments.Create(new()
{
    Name = "tides-env",
    Config = new BetaCloudConfigParams { Networking = new BetaLimitedNetworkParams() },
});
var agent = await client.Beta.Agents.Create(new()
{
    Name = "Tide Helper",
    Model = new BetaManagedAgentsModelConfigParams { ID = "claude-opus-5-6" },
});
var session = await client.Beta.Sessions.Create(new()
{
    Agent = agent.ID,
    EnvironmentID = environment.ID,
});
```

The property names differ: `Agent` takes the agent's ID, and `EnvironmentID` takes the environment's. Agents persist, so the first two calls belong in setup, with their IDs stored.